A developer tuning a warehouse inventory agent starts a paid benchmark script from a Claude Code session. The script reads its key and endpoint from whatever the terminal environment holds, and she assumes those are the ones her application uses.

That assumption is a known pitfall. The shell may hold Claude Code's own credential and base URL (the address that API requests are sent to) rather than the application's. For any billed timing run against the Claude API, the credential variable and base URL should be checked against the application's own config or code.

The `/claude-api latency-optimize` workflow makes this check and names both values in the one-line description it gives before a run. A user who is leaving the session unattended gets the same details in the plan beforehand. If the code doesn't settle which credential and base URL the application uses, that unattended run doesn't happen.